**What goes into defining a tool for Claude?**

*First time building with tools on the Claude API. Is it just a matter of handing over a schema, or is there more to think about?*

A schema is one of three concerns. Defining tools means specifying the tool schemas, writing effective descriptions, and controlling when Claude calls your tools. Plan for all three when you design a tool.

If you use the beta tool runner, you define tools with your SDK's helpers and let the runner execute them. In the Python SDK, the `@beta_tool` decorator defines a tool from type hints and a docstring. With the async client, use `@beta_async_tool` on an `async def` function instead.